# Logging spec: what to record when Claude refuses under fallback credit

With fallback credit (beta), a refused Claude request may return a token that a retry on a fallback model redeems. One log record per refusal makes missing credit explainable.

| Record | Why it matters |
| --- | --- |
| Model | Support covers `claude-sonnet-5-5`, `claude-sonnet-5-6`, `claude-opus-5`, `claude-opus-5-5`, `claude-opus-5-6`, `claude-mythos-5-1`, `claude-mythos-5-2`, `claude-fable-5`, `claude-fable-5-1` and `claude-fable-5-2`. Without support, both token fields are `null`. |
| Beta sent | Each of the two requests needs one of `fallback-credit-2026-07-01`, `fallback-credit-2026-06-01`, `server-side-fallback-2026-07-01` or `server-side-fallback-2026-06-01`. A mix is fine. |
| Batch and `resumption` flags | Either one rules out a token. A `resumption` request resumes on another model. |
| Cache reads and output | The request needs cached tokens read or continuable output. |
| Refusal category | Some categories impose extra conditions. |
| Last tool call | A refusal after a call that broke your schema has no token. |

**When to write the record.** For streamed requests, wait for the final `message_delta`. That event delivers `fallback_credit_token` and `fallback_has_prefill_claim` together.

**Absent versus `null`.** Store these as different states. Some cloud platforms omit `fallback_has_prefill_claim` even though the token has a value.

**Retries.** Log a refused retry as a refusal of its own, since it can return a new token.

**Outcome.** The `usage.fallback_credit` object reports the result of redemption. Of the four betas, `fallback-credit-2026-07-01` is the only one that provides it and the object form, so treat its absence under the other three as normal.

**Expected error.** A 400 for `server-side-fallback-2026-07-01` on Amazon Bedrock or Claude Models on Google Cloud (Google managed) is a configuration mistake. Send another beta there.